Every failed web lookup in Samir's homework-help app is logged as "search broke", which tells him nothing when he reviews the week's problems. The Claude API's beta Messages endpoint describes these failures more precisely. In a `web_search_tool_result` block, `content` can be an error object instead of an array of results. That object has `type: "web_search_tool_result_error"` and an `error_code` with one of six values: `invalid_tool_input`, `unavailable`, `max_uses_exceeded`, `too_many_requests`, `query_too_long` or `request_too_large`. Samir checks the `type` of the content first, then records the `error_code` and counts each of the six separately.

```json
{
  "type": "web_search_tool_result",
  "tool_use_id": "srvtoolu_def456",
  "content": {
    "type": "web_search_tool_result_error",
    "error_code": "query_too_long"
  }
}
```